**Q: Claude Mythos Preview: does it have dedicated documentation?**

Yes. The Claude Mythos Preview System Card is devoted to that model and can be read at https://www.anthropic.com/claude-mythos-preview-system-card. A system card is the document that describes a Claude model in detail. This one stands apart from the cards for the numbered Mythos models: Claude Mythos 5, Claude Mythos 5.1 and Claude Mythos 5.2 each share a card with the Claude Fable model of the same version, whereas Claude Mythos Preview is listed by itself on the Model cards page of the Claude Platform documentation.